# Memo to the PKI team: certificate profiles for our MCP tunnel

We run an MCP tunnel on Claude Platform (research preview). Its setup component can generate compliant certificates without our involvement: an ECDSA P-256 CA valid for 5 years, plus an RSA 4096-bit server certificate with a wildcard Subject Alternative Name (SAN) valid for 90 days. The two profiles below matter only because we are issuing the certificates from our own PKI instead.

## Rules shared by both certificates

Each must be within its validity period. Keys are RSA 2048-bit or larger, or ECDSA P-256 or larger. Signatures use SHA-256 or something stronger.

## Profile A: the CA we register with the tunnel

| Property | Requirement |
| --- | --- |
| Format | A single PEM-encoded certificate, up to 8 kB |
| `BasicConstraints` | Present, `CA:TRUE`, critical |
| `SubjectKeyIdentifier` | Present |
| `KeyUsage` | Includes `keyCertSign` |

## Profile B: the server certificate

The tunnel proxy presents this certificate during inner TLS.

| Property | Requirement |
| --- | --- |
| Issuer | A registered CA, signing directly |
| `AuthorityKeyIdentifier` | Present and equal to the CA's `SubjectKeyIdentifier` |
| SAN | A DNS name matching `<route>.<tunnel-domain>` |
| `ExtendedKeyUsage` | Includes `serverAuth` whenever the extension is present |

## Two points to watch

Intermediates are not allowed between the registered CA and the server certificate. The CA that signs Profile B has to be the one registered under Profile A.

For the SAN, a route is an entry in the proxy's `routes` map, and each route's hostname needs a matching name. Issuing `*.<tunnel-domain>` covers all routes with one entry.